When a user's contact details change after they were given to the official registry of Model Context Protocol (MCP) servers, the user is expected to inform the operators promptly, because any identification or contact information supplied has to stay accurate and current. Activity on the service may also be monitored, for two stated purposes: ensuring quality and verifying that the terms are being followed. Both points belong to the Account Information provision of the Terms of Service for the official MCP Registry, a preview service.